**Q: Claude Mythos 5.2, computer use. One tool version that works on every platform?**

That would be `computer_toolset_20260801`. Claude Mythos 5.2 and Claude Fable 5.2 both take the toolset wherever computer use is offered, and it is GA with no beta header.

The two older versions fare worse with these models:

- `computer_20251124` is rejected everywhere except Amazon Bedrock.
- `computer_20250124` is rejected on every platform, Bedrock included.

A Bedrock-only service could therefore stay on the beta `computer_20251124` with Fable 5.2 or Mythos 5.2, but that request would be rejected on the Claude API, Claude Platform on AWS, Google Cloud Vertex AI or Microsoft Foundry.